**Case study: a dependency-upgrade agent with a cost ceiling**

A team plans an agent that upgrades a project's dependencies. Claude will make many tool calls and decisions before producing output for a human to answer. The team has a predictable cost ceiling per task, and it wants a progress report when tokens run low instead of an upgrade cut off mid-action.

Those requirements match what task budgets on Claude Platform are best suited to. A task budget is an advisory token allowance for the whole agentic loop. It fits when Claude should self-regulate spend on a long-horizon task, when a per-task cost or latency ceiling exists, or when Claude should summarize findings and report progress as it nears the limit.

The team also wants careful reasoning at every step, which is a separate control. Effort sets how thoroughly Claude reasons about each step, and the task budget caps the total work over the loop. Since both live in `output_config`, the first request with the Python SDK and `claude-opus-5-6` sets them together (tool definitions are left out here):

```python
client = anthropic.Anthropic()

with client.beta.messages.stream(
    model="claude-opus-5-6",
    max_tokens=128000,
    output_config={
        "effort": "high",
        "task_budget": {"type": "tokens", "total": 64000},
    },
    messages=[
        {"role": "user", "content": "Upgrade outdated dependencies and report what changed."}
    ],
    betas=["task-budgets-2026-03-13"],
) as stream:
    response = stream.get_final_message()
```

The `betas` entry supplies the required beta header. The team uses the Claude API now and may move later, so it notes that the feature is also in beta on Microsoft Foundry, Claude Platform on AWS, and both the Anthropic managed and Google managed forms of Claude Models on Google Cloud.